Priya, a workspace administrator at a marketing agency, wants to see whether older Claude chat projects still draw activity or whether only the new ones do. She has been guessing each project's age from its name.

The guessing is unnecessary with Get Chat Project Usage, the Claude API's beta endpoint at `GET /v1/organizations/analytics/apps/chat/projects`. Each response row includes `created_at`, the project's creation timestamp in RFC 3339 format, a standard way of writing a date and time. A value looks like `2019-12-27T18:11:19.117Z`.

She can parse that string and sort projects by age in her own report. Her code has to handle a missing value, because `created_at` is null if the project was deleted before attribution was recorded. The endpoint is open to organizations on a Claude Enterprise plan, and her API key must carry the `read:analytics` scope.